A person chatting with Claude doesn't always have to ask for a picture to get one. When Claude judges that seeing something would make an explanation clearer, it may build a diagram, chart or interactive view unprompted. If it doesn't, or the person wants to be sure of getting one, they can simply ask for it in the message. Both routes lead to an inline visual.